The `env` block of Claude Code's managed settings is where administrators define proxy variables, including `NO_PROXY` (the list of hosts that bypass the proxy), for their organization's local Code tab sessions in Claude Desktop. The managed settings reach computers through MDM or as a deployed file. Developers must be running Claude Desktop v1.44121.0 or later for this to work.